# Two Ways to Install QuickDesign for Claude Code: npm Versus the Plugin Marketplace

The QuickDesign CLI (`@quickdesign/cli`) has two parts: the `quickdesign` binary, which does the generating, and a Claude Code skill. Its README offers two install routes that deliver these parts differently. Both require Node.js 18.17 or later.

**Option A, npm:**

```bash
npm install -g @quickdesign/cli
quickdesign init
```

**Option B, the Claude Code plugin marketplace:**

```text
# Inside Claude Code:
/plugin marketplace add ottasilver/quickdesign-cli
/plugin install quickdesign@quickdesign

# Still need the binary on PATH for actual generation:
npm install -g @quickdesign/cli
```

| | Option A: npm | Option B: plugin |
| --- | --- | --- |
| Binary | Installed by npm | Not bundled; still installed by npm |
| Skill location | `~/.claude/skills/quickdesign/` | `~/.claude/plugins/quickdesign/` |
| How the skill arrives | Copied by the one-time `quickdesign init` | Distributed as `SKILL.md` plus `references/`, `pipelines/` and `models/` |
| Skill updates | Manual `quickdesign init --skill-only --force` | `/plugin marketplace update` |

The README describes Option A as best for standalone CLI users and for scripted or CI use. Option B leaves out node binaries to keep its distribution lean, which is why the npm command appears in both routes.

With Option A, the skill does not appear on `npm install` alone. `quickdesign init` is intentionally never triggered by the install, since that would break CI and scripted installs and would change `~/.claude/skills/` silently, without consent. The user runs it once per machine, on purpose.

The two routes are compatible. Someone who used npm first can add the plugin, which lives alongside `~/.claude/skills/quickdesign/` without conflict. For a clean switch, the old copy is removed after the plugin is installed with `rm -rf ~/.claude/skills/quickdesign`.